Two co-founders of a quoting tool for freelance translators disagree. Their early product has gone five iteration cycles without meaningful progress, and Idris wants to rewrite the onboarding while Mei wants to start over. They have just run their retention data, user feedback and original problem hypothesis through Claude, asking whether one segment responds differently, whether the gap is positioning or product, and what would have to be true for the product to find product-market fit.

That exercise is the MVP-stage diagnostic from Anthropic's "The Founder's Playbook: Building an AI-Native Startup," and the guide says how to use the result: "Let the answers determine whether you adjust, pivot, or return to the Idea stage." The founders therefore have three paths, and the diagnostic's answers choose among them. The guide treats results that don't confirm the starting direction as the system working, and asks founders to stay open to a more fundamental change.